Without trademarks in a user's practice, there are no brand protection questions (Part 6) and no escalation questions about clearance findings. Without patents, escalation leaves out freedom-to-operate (FTO) findings, and if invention intake is added, the practice profile's "patent filing strategy" field is passed over. Open source findings come up in escalation (Part 5) only for users who do open source work. These conditions are set by the cold-start-interview skill, the onboarding interview of the ip-legal plugin in Anthropic's claude-for-legal repository.